Hannah, a business intelligence developer, finds that her usage dashboard stopped refreshing on Tuesday. Before debugging her pipeline, she wants to rule out that an administrator switched something off for the organization.

The Claude API's compliance activity feed records when the organization's `analytics_api` capability was enabled or disabled. The activity type is `org_analytics_api_capability_updated` (the `OrgAnalyticsAPICapabilityUpdated` object):

```
GET /v1/compliance/activities?activity_types[]=org_analytics_api_capability_updated
```

One type covers both directions, so Hannah reads two booleans to learn which way the change went. `previous_value` says whether the analytics API capability was enabled immediately before the change, and `current_value` says whether it is enabled immediately after. A record with `previous_value` `true` and `current_value` `false` means the capability was turned off. Both fields are optional and can be null, so her code must not treat a missing value as `false`.